**Q: My Claude Managed Agents session has a lead agent and a few helpers. Does all their activity end up jumbled in one log, or can I look at a single agent?**

You can look at one agent at a time. In Managed Agents multiagent orchestration (beta, header `managed-agents-2026-04-01`), each agent works in a session thread with its own isolated context, and every thread has its own event stream. Reading a thread's events shows what that agent did.

Threads are also something you manage. You can list them, interrupt one, or archive one, and you can handle tool permissions across them. Archiving matters for subagents, the agents that the lead delegates tasks to: a subagent's thread stays available until you archive it, so until then the lead agent can send it follow-up messages.